**Q: Once the formal review queue is on in Claude for Law School Clinics, I assume routine drafts get cleared automatically and we can drop case rounds. Is that how it works?**

Neither assumption holds. The supervisor-review-queue skill in the `legal-clinic` plugin of Anthropic's claude-for-legal repository does not auto-approve anything. The professor approves each item before it goes to a client or court.

Nor does the skill replace the supervision structure the clinic already has. It describes itself as "a gate for work product, not a substitute for case rounds, one-on-ones, or watching students in action." The queue controls when a student's intake write-up, draft, memo, status update or client letter is released, while the clinic's other forms of supervision continue alongside it.